**`error.details.error_code` in refused Admin API storage requests**

`error.details.error_code` is the response field that gives the reason the Claude Admin API refused a customer-owned storage request in Enterprise Frontier Safeguards (EFS), a beta feature. In the Python, TypeScript, C#, Go, Java, PHP and Ruby SDKs, a refused call fails with an error whose text includes the entire response body, so you can find the field by reading that text. The Rust SDK works differently. Its error text leaves the body out, and you get the code by calling `error_code()` on the API error.